Updating a customer relationship management system (CRM), approving a pull request (PR) and resolving an IT ticket are three real-world actions that one Claude marketplace plugin says Claude can take from a single interface, alongside searching knowledge. The plugin making that claim in its listing is Natoma, which describes itself as linking Claude to all of an organization's internal tools, enterprise apps and data.